**"Application isn't supported" or a crossed-out Claude Science icon on macOS**

When macOS says the Claude Science desktop app isn't supported, or shows the app's icon crossed out, the installed copy is for the other kind of Mac. That copy can't run on this computer. The standalone app has closed and is no longer offered for download. Claude Science is now in Claude, and saved work from the old app can be added at claude.ai/move-claude-science.